# Glossary: the names in a Claude API Rust stream

Six identifiers from the Claude API Rust SDK cover most streaming code. In the snippets, `client` is an SDK client and `params` holds the message request.

**`create_stream(params)`** is the method on `client.messages()` that requests a streamed response, one that arrives as a series of events.

**`accumulate()`** gives the stream a second job. Besides handing out events, an accumulating stream assembles the final message, so a single request supplies both the incremental text and the finished result. Its position is fixed: it is chained onto `create_stream(params)`, and the `.await?` follows it.

```rust
let mut stream = client.messages().create_stream(params).accumulate().await?;
```

**`try_next()`** fetches the next event. The binding above is declared with `let mut`, and each `stream.try_next().await?` produces `Some(event)` for as long as events remain. A `while let` loop therefore ends when the stream does, and the `?` passes any error up to the caller.

```rust
while let Some(event) = stream.try_next().await? {
    // handle one event
}
```

**`final_message()`** returns the complete message that the accumulating stream built. It remains available after the loop has read every event.

**`usage.output_tokens`** is the field of that complete message that holds the number of output tokens.

```rust
let message = stream.final_message().await?;
println!("{} output tokens", message.usage.output_tokens);
```

**`anthropic::StreamError::Event`** is the error variant for an API error that occurs in the middle of a stream. It has a `kind()` method. The SDK makes no retry of a stream that has already begun.